The `DELETE` method on `/v1/organizations/plugins/{plugin_id}/installation_settings/{target}` clears a single installation setting, the value that controls who can use an organization-owned plugin. It belongs to the Plugins API, which only Claude Enterprise organizations can call. The `{target}` segment takes one of two forms: the literal word `organization`, or a group ID that begins with `rbac_group_`. Anything else gets a `400`. The Enterprise Admin API key must carry the `write:plugins` scope, and a member-owned plugin answers `404` because it has shares instead of installation settings.